A developer working with the Flutter Zoom Video SDK cannot assume that the Flutter wrapper, the native SDKs and the documentation all match, because each of the three can drift independently of the others. That warning comes from Version Drift, a troubleshooting page in the partner-built Zoom plugin, a Claude plugin for planning, building and debugging Zoom integrations that is kept in the anthropics/knowledge-work-plugins repository on GitHub.